To draw dice on screen, Arjun wrote a regular expression that picks numbers out of his tool's sentence "Rolled 2d6: [3, 5] total=8". He is a statistics teacher who codes on weekends, and he considered dropping the sentence altogether in favor of raw data.

His display is an MCP App, interactive UI that an MCP server renders inside a Claude conversation. A tool with an MCP App returns both forms at once. `structuredContent` is the object that the UI reads, and `content` is the text that stays for hosts that don't render UI. The `roll_dice` handler in the JavaScript MCP Apps quickstart server ends this way:

```js
return {
  content: [{ type: 'text', text: `Rolled ${count}d${sides}: [${rolls.join(', ')}] total=${total}` }],
  structuredContent: { sides, count, rolls, total },
};
```

Arjun's display can read `rolls` and `total` directly, and text-only hosts still get the summary of the roll.